**Post-incident report: a Claude model upgrade that was blamed for a cache failure**

*Summary.* A team running a support-ticket classifier on the Claude API moved it to a different Claude model and recorded a higher cost per ticket. They nearly reverted the change. The cause turned out to be prompt caching, the feature that reuses the leading portion of a prompt (the cached prefix) across requests.

*What was missed.* Cache health had been confirmed once, at setup. The Claude prompt cache is per model, so a healthy result on the old model said nothing about the new one. A change of model or effort can invalidate a working cache without any visible failure, and the extra spend then looks like the model's own behavior.

*Diagnosis.* The team ran the three-part quick health check:

1. Are cache breakpoints set? They were.
2. Is `cache_read_input_tokens` nonzero in responses? It was zero, which fails the check.
3. Is the cached prefix free of dynamic content? It was not. The same deployment had added a per-request value to the prefix.

*Fix.* The dynamic value was removed from the cached prefix, nonzero reads were confirmed, and cost was measured again. The earlier figure was discarded.

*Follow-up actions.*

- Repeat the health check after every model decision and every effort decision, and accept a cost figure only once the check passes.
- Make sure each engineer knows how the usage fields look when the cache loop is healthy.
- When cache reads drop, identify the specific invalidator responsible before drawing conclusions about the model.